**Messages API + Agent Skills: where do the Skills execute, and what must the request contain?**

They run inside the container that belongs to the code execution tool. For that reason, a Messages API request that uses Agent Skills (Claude's packaged instructions, metadata and optional resources) needs two things:

1. The code execution tool, which supplies the container.
2. An entry for each Skill in `container.skills`, giving that Skill's `type` and its `skill_id`.

A request using three Skills lists three entries, each carrying both fields, alongside the code execution tool. This setup is specific to the Messages API. Managed Agents attaches Skills differently, through the agent's `skills` array or a GitHub repository mounted on the session.